After finishing a feature, a mobile developer asks Claude Code to review her changes. The findings are useful, but she would rather have them applied to her files than retype each one by hand.

Claude Code 2.1.152 made this possible with a flag on the review command:

```
/code-review --fix
```

With `--fix`, the review runs first, and its findings are then applied to the working tree, meaning the files checked out in her project. It surfaces reuse, simplification and efficiency suggestions.

In 2.1.152, typing `/simplify` invoked `/code-review --fix`, so the two did the same thing in that release. That link did not last. Version 2.1.154 changed `/simplify` to run a cleanup-only review (reuse, simplification, efficiency, altitude) and apply the fixes, instead of the full `/code-review --fix` bug-hunting review.